Testers of a remote music-lesson app report that the video tiles stay in their old positions after the video area changes size. The developer also wants to react to clicks and key presses over the video.

Two callbacks of `ICustomizedVideoContainerEvent`, a Custom UI mode interface in the Zoom Windows Meeting SDK, handle these needs, as the partner-built Zoom plugin's Virtual Method Implementation Guide (anthropics/knowledge-work-plugins, SDK v6.7.2.26830) describes them:

```cpp
void onLayoutNotification(RECT wnd_client_rect) override;
void onWindowMsgNotification(UINT uMsg, WPARAM wParam, LPARAM lParam) override;
```

`onLayoutNotification` signals that the video container was resized. It is the place where the app recomputes positions and lays out its video elements again, so the tile-arranging code belongs there.

`onWindowMsgNotification` forwards mouse and keyboard window messages from the SDK's child HWND, the handle of the SDK's child window. The developer's click and key handling for the video area goes in that method.